A build engineer on Linux wraps a script that builds container images with rootless podman, and the step needs to set up its own isolation inside the sandbox. By default, Anthropic Sandbox Runtime (srt) doesn't let a sandboxed command create user namespaces of its own.

The Linux option `allowNestedUserNamespaces` (boolean, default false) permits it. The srt README says to turn it on only where the commands have to sandbox themselves that way: a browser with its namespace sandbox, rootless podman or buildah, a nested bubblewrap, or `unshare -r` in a build script. It also says to treat `denyWrite` and the mandatory denies as not holding against any command run under it.

```json
"allowNestedUserNamespaces": true
```

Since only the podman step needs it, the engineer can give the option for that single command, in the configuration passed to `wrapWithSandbox`.